A request leaving a Claude Tag sandbox in an Anthropic-hosted environment ends in one of three ways: sent with a credential, sent without one, or blocked entirely. It gains a credential, attached outside the sandbox, when it matches an admin rule. It goes out with no credential when only an allowed domain or the environment's network access setting covers the host. It is stopped when nothing matches. The component making this decision is Agent Proxy, and it handles the sandbox's outbound requests except git operations and GitHub API requests, which use the GitHub proxy.